**Need an agent with the agent toolset plus my own custom tool. How do arrays work with `ant` flags?**

Repeat the flag once per element. In the `ant` CLI, repeatable flags build arrays: every `--tool` or `--event` you add appends one more element. For two tools, write `--tool` twice:

```bash
ant beta:agents create \
  --name "Research Agent" \
  --model '{id: claude-opus-5-6}' \
  --tool '{type: agent_toolset_20260401}' \
  --tool '{type: custom, name: search_docs, description: Search the documentation, input_schema: {type: object, properties: {query: {type: string}}}}'
```

Each value here uses the relaxed YAML-like syntax with unquoted keys, and strict JSON works as well. Agents are a beta resource; commands under `beta:` attach the appropriate `anthropic-beta` header without extra flags.